`InputResponseRequestParams`, defined in Model Context Protocol (MCP) proposal SEP-2322, Multi Round-Trip Requests (created 2026-02-03), extends `RequestParams` with two optional fields. `inputResponses` carries the client's answers to the requests that a server issued in an `InputRequiredResult`, and `requestState` returns the server's state string. These parameters may be included in any client-initiated request. For each key in the server's `inputRequests` map, the same key must appear in `inputResponses` with the associated response.

```typescript
export interface InputResponseRequestParams extends RequestParams {
  inputResponses?: InputResponses;
  requestState?: string;
}
```